Controlled file and network access is a Claude Cowork protection with two parts. Claude can only read and write files in folders you have connected, and its network access follows the egress settings you have configured. Those egress permissions don't apply to the web fetch tool, the web search tool or MCPs, including Claude in Chrome. Claude can take real actions on your behalf with the local files you grant, so review its planned actions before letting it proceed, especially when sensitive files are involved.